**Worked example: following one tool call through `commerce_common`**

Suppose a developer is reading the anthropics/commerce-agents repository from Anthropic and wants to know which files of the shared `commerce_common` package are involved when the shopping agent, running on the Messages API, calls a tool and shows a component. The trail touches five modules, plus a sixth for text treated as data.

The developer starts in `turn.py`, which holds the Messages API turn helpers. Eager tool dispatch, tool-result blocks, usage and the model-call log record are there, as are the stop reasons that end a turn. Its `StreamedRound` carries a round's `ui_partial` frames as the round streams, and input that goes unparsed produces an error result.

Next comes `execution.py`. `BaseToolExecutor` is responsible for dispatch, the failure ladder, skills, presentation, delegates and memory. If the call has a `status` line, `split_status` is what hands it to the host.

A tool may be backed by a separate model task. That case leads to `delegation.py`, where `DelegateExtension` defines an isolated model task behind a tool.

For the component on screen, the developer opens `presentation.py` and finds `PresentationComponent`, `PresentationExtension` and `run_presentation`, together with `enrich_partial` for `ui_partial` frames. Events are defined in `streaming.py`, which holds `AgentEvent`, `ToolOutcome` and `to_sse`; the module docstring lists the events.

One question remains: how text that the model reads as data is handled. The answer is `Fence` in `fencing.py`, which sanitizes and fences such text. Chip hygiene lives in that module as well.